**Moving a single-file Claude script into our existing solution: keep the header lines?**

*A colleague sent me a C# script that begins with `#!/usr/bin/env dotnet` and `#:package Anthropic@*`. I want it to become `Program.cs` in a project we already have.*

Delete both lines. They are .NET file-based-app syntax, and a file compiled through an existing `.csproj` fails on either one with `CS1024: Preprocessor directive expected`. Add the Anthropic C# SDK to the project with `dotnet add package Anthropic` instead, and keep `Program.cs` as a plain body: `using` statements first, top-level statements after them.

```csharp
using System;
using Anthropic;
using Anthropic.Models.Messages;

AnthropicClient client = new();

var message = await client.Messages.Create(new MessageCreateParams
{
    Model = "claude-opus-5-6",
    MaxTokens = 1024,
    Messages = [ new UserMessageParam { Content = "Hello, Claude" } ],
});

Console.WriteLine(message);
```